Part 4 of the cold-start-interview skill, in the ai-governance-legal plugin of Anthropic's claude-for-legal repository, goes beyond team structure and sign-off. It has Claude ask whether anything about AI was escalated to the board or C-suite in the last year. It then turns to external commitments: whether the company has signed voluntary AI commitments, adopted industry standards or published a customer-facing AI principles page, and whether it publishes an AI transparency report or has public AI principles. The skill is the setup interview that learns a company's AI governance practice.